# Briefing: what the Theme examples plugin reads, writes and stores

**Subject.** Theme examples, a plugin in Anthropic's `claude-plugins-official` repository, draws animated scenes behind the Claude Code desktop window. The statements below are the claims of its README.

**What leaves the machine.** The README states: "It sends nothing anywhere."

**What it reads.** The plugin watches Claude's replies for a single word, "merged", which sets off a fireworks show, and it keeps none of that text. At the start of each turn it checks the chosen theme without reading any text of the user's prompt. From the environment it takes one variable, the desktop app's id for the session, which lets it tell sessions apart.

**How it finds the project.** For a session in a git worktree, the plugin asks Claude Code for the session's folder and repository, then looks from the project folder upward for an entry named `.git`. No file is opened in the process.

**What it writes.** A line in Claude Code's debug log records how the project was found, and another follows whenever that changes. Neither contains a path, and the log is kept when Claude Code runs with debugging on. A failed background step produces a dim line in the transcript with the error's own words, and that line is not sent to Claude.

**What it stores.** Three things are saved:

- The name of the chosen theme, per project, under the project folder's path. For a session in a linked git worktree, that path is the matching folder in the repository's main working tree.
- The theme name of a session that made its own choice, under the session's id, kept for the 200 sessions that chose last.
- The fact that the show on "merged" was turned off, if the user did so.